**Logging out and back in after the Claude Enterprise seat migration**

Logging out and logging back in is the step that all employees should take once the Claude Enterprise seat type migration is complete. The migration replaces Standard and Premium seats with a single Claude Enterprise seat. A fresh login refreshes the experience and ensures that legacy settings are not cached. The advice covers everyone in the organization: the Primary Owner, Owners and Users. Timing matters, as the step belongs after Anthropic has finished the migration.